**Retrying the delete of a draining EFS bucket record**

About 30 minutes can pass before a repeated delete succeeds for a `draining` Amazon S3 bucket, one that its last workspace has detached, in Enterprise Frontier Safeguards (EFS), a Claude Platform beta. During that time you resend the Admin API delete of the External Storage, Anthropic's record of the bucket, every few minutes. Refusals that continue past one hour call for your Anthropic account team. A 503 response leaves everything as it was, and a later attempt is the remedy. The every-few-minutes retry applies when the record shows `status.removal_started` as `true`.